**I set `"allow"`, so why does Claude still prompt?**

*Marketplace plugin, Claude Desktop on 3P. Tool on its MCP server is set to `"allow"`, yet users get approval prompts. What am I missing?*

For a marketplace plugin's server, `"allow"` removes the prompt only when every one of these holds:

- The marketplace is in `allowedPluginMarketplaces`.
- The session is in the Claude tab, which includes a scheduled run with nobody at the computer.
- The session is in **Manual**. In **Auto**, the safety classifier still reviews each call.
- No `"ask"` or `"blocked"` value covers the tool. On these servers, a wildcard `"ask"` or `"blocked"` outranks an exact `"allow"`.
- The device's own Claude Code managed settings don't replace your plugin server lists.